A status page that Arjun built for his observability team went blank in three cells after he upgraded the Anthropic TypeScript SDK: the latest delivery failure, its time, and the time of the latest success. His cleanup script also stopped logging which destination it had just removed.

Both symptoms come from version 1.22.0, released on 2026-12-16, which removed deprecated fields from beta telemetry destinations. Since that version, `last_error`, `last_error_at` and `last_success_at` are read under `delivery_health.traces` instead of directly under `delivery_health`. Arjun changes each path accordingly, so `delivery_health.last_error` becomes `delivery_health.traces.last_error`, and the two timestamps move the same way. For the cleanup script, the API's response to deleting a telemetry destination has `telemetry_destination_id` instead of `id`, so he logs that field.